Did a leaked Admin API key touch the Admin API as well as the Claude Compliance API? Answering that needs a second Activity Feed query, sent without `activity_types[]=compliance_api_accessed`, because the feed files those calls under other activity types. The ID to match also changes, as it has a different prefix from the key's `api_key_id`. In the unfiltered results, the relevant entries have a matching `actor.admin_api_key_id` and an `actor.type` of `admin_api_key_actor`.